Priya runs sales at a machine shop and wants one status column for requests for quotation (RFQs): "live" or "dead." A customer who has not answered questions in two weeks would land in "dead."

Anthropic's claude-for-manufacturing plugin keeps two fields instead. Its intake form contract (version 7), the shape the `customer-inquiry-intake` skill emits and the `quote-build` skill consumes, treats them as different axes. `inquiry_state` is where the inquiry is in its own life: `open`, `stale` while waiting on the customer, or `superseded` by a revision. `bid_decision_state` is whether a human has ruled on it: `draft`, `confirmed` or `declined`.

The contract warns that confusing the two "is how a quiet customer silently becomes a no-bid." Priya's silent customer changes the first field only. The second field stays at `draft` until an estimator rules.